**Chaos experiments suggested for a particular service**

Choosing which chaos experiment to try on a given service can begin with a suggestion fitted to that service and to the places where it is weak. According to the listing for the Steadybit connector in the Claude marketplace, such tailored suggestions come from Steadybit's AI, which belongs to the Steadybit reliability and chaos engineering platform.